**My Rust tool already sends messages to Claude with the `anthropic` crate, and now it has to call Anthropic's Admin API too. Which extra crate should I install for that?**

You can stay with the crate you have. Admin API support is part of the Anthropic Rust SDK, behind an optional Cargo feature named `admin`. A Cargo feature is a piece of a crate that you turn on for your project, and this one takes a single command:

```bash
cargo add anthropic --features admin
```

For the SDK's reference, see https://docs.rs/anthropic. Bear in mind that the Rust SDK is in beta: until version 1.0, a minor release can include breaking changes.